A model refusal and a failed final API request can look alike in the Python Agent SDK, since both usually reach your code as a `ResultError` whose subtype is `"success"`. To separate them, first test whether `e.data.get("stop_reason")` equals `"refusal"`, then whether `e.terminal_reason` equals `"api_error"`. Any other case can be reported with `e.terminal_reason or e.subtype`. Version 0.2.140 or later is required for catching this exception.

```python
from claude_agent_sdk import ResultError


def describe(e: ResultError) -> str:
    if e.data.get("stop_reason") == "refusal":
        return f"Model declined to respond: {e}"
    elif e.terminal_reason == "api_error":
        return f"API request failed: {e}"
    return f"Query ended with an error result ({e.terminal_reason or e.subtype}): {e}"
```